A preliminary finding sent to Anthropic as a placeholder would become the permanent one. Suppose a reviewer has read two of five flagged messages and wants to report early, planning to correct the answer after reading the rest. That correction can't happen, because the first answer closes the case for good. This is how the respond request works in the Safety Cases API (beta), the Compliance API interface for listing, reading and answering the Safety Cases that Anthropic sends. Hold the request until all investigation of the flagged messages is done.